A sales operations coordinator has been pasting blocks of numbers from a commission workbook into a chat with Claude and typing out a few formulas underneath. The questions he really has are about which cells feed which, across tabs.

Uploading the file itself is the better route, because it lets Claude read the formulas and trace cell references directly. There are two ways to do it in Claude:

- Click the (+) button in the chat bar and browse for the file.
- Drag the file and drop it into the chat box area.

An XLSX workbook is a typical upload. Any additional data files that he wants analyzed go in the same way, alongside the spreadsheet.